**MCP traffic rule for the remote Microsoft 365 connector**

Model Context Protocol (MCP) traffic to the connector service's host needs its own allowance on any firewall or secure web gateway that filters by application. This applies to the remote Microsoft 365 connector, which Anthropic hosts for Claude Desktop on 3P at `microsoft365.mcp.claude.com` (or the deployment's own hostname). Allowing the host alone may not be enough: equipment of this kind can classify the connection as MCP traffic and block it on that basis.